Ready, for a pod in a Helm install of a Claude Enterprise MCP tunnel, means connected to Anthropic. After you apply a connect token change, wait until no old pod remains and each new pod reports that state. If you switched to a new Secret and the new pods never get there, keep the old token, restore the old Secret name in `tunnel.connectTokenSecret`, and apply that change. The recovery needs the old name, so record it before you set the new one.